With `max_uses` set to 5 on the web search tool, Claude Opus 5.6 ran one search in Anthropic's streaming example for the Claude Messages API. That count was absent from the opening `message_start` event, whose `usage` object listed token figures and lacked a `server_tool_use` field. It appeared near the end of the stream, in `message_delta`. The path to read there is `usage.server_tool_use.web_search_requests`, and its value was 1.